"Quick Probes" is step 6 of the Zoom plugin's Video SDK Unity runbook, found in Anthropic's knowledge-work-plugins repository, and it holds three tests for a Zoom Video SDK Unity integration. The first is that token issuance and the join flow succeed once end-to-end. The second is that audio/video publish-subscribe operations complete with the expected callbacks. The third is that leaving and rejoining works without leaked listener or stream state.